Six community radio stations pay for a service that summarizes their broadcast transcripts. Each week the developer gathers all pending transcripts into one bulk job for Claude, and now he wants each summary request credited to the station it came from.

A single mixed job can't do that. The Claude API ties requests to an end customer through a user profile, whose `uprof_` ID is sent in the `anthropic-user-profile-id` header. With Message Batches, the batch's header applies to every request inside it. A batch holding all six stations' transcripts under one station's ID would put everything under that profile.

The job should group transcripts by station and submit one batch per station, each with the ID stored on that station's customer record. Six stations with pending work means at least six batches.